Before connecting 2,000 call-center staff to Claude Desktop, Ingrid wants to size the database behind her LLM gateway. She fears that every answer from Claude will set off a fresh lookup of the employee's spending.

Claude Desktop paces those lookups. After Claude's replies, it sends `GET /api/oauth/usage` to the gateway at most once a minute when the user is at 75% or more of a limit. Otherwise it sends the request at most once every five minutes. An agent at 40% who gets ten replies in five minutes therefore causes at most one such request, while an agent at 80% can cause about one per minute.

Ingrid also counts the other triggers: app start, the user returning to the app, a limit resetting, and opening **Settings > Usage**, which requests right away and then every five minutes while open in the active window.